**Q: Our MES export sometimes fails overnight. If I run the morning report in Claude for Manufacturing, where would I find out that the numbers are old?**

You would see it at the top of the report. Step 1 of the daily-production-report skill in the Claude for Manufacturing plugin confirms freshness before any production figures are worked out. It checks the data quality report from the `data-consolidate` skill and the `as_of` value that each row of the consolidated dataset carries. When last night's export did not land, the skill tells Claude to say so at the top of the report, directly under any safety block. Safety keeps first place: nothing about data age goes above a safety-flagged record, not even a one-line note.